**MCP prompts**

Prompts are one of the three core primitives of the Model Context Protocol (MCP), alongside tools and resources. An MCP prompt provides pre-crafted, high-quality instructions for a common workflow, and document formatting is an example of such a workflow. MCP servers expose prompts and MCP clients consume them. Of the primitives that connect Claude to external services, prompts are the user-controlled one.